Every request from a Claude Code background session used to fail when the shell it was dispatched or backgrounded from authenticated only through a cloud provider gateway. The cause was that the gateway endpoint and its auth-bypass flag never reached the session's environment. Claude Code v2.1.251 fixed this for these terminal-free sessions, managed in agent view (`claude agents`, research preview): it passed a gateway exported in that shell, such as `ANTHROPIC_BEDROCK_BASE_URL` or `ANTHROPIC_VERTEX_BASE_URL`, along to the session's worker under the conditions that apply to `ANTHROPIC_BASE_URL`.